**Does `role: "user"` in a hook transcript always mean a person typed it? And will turns alternate?**

No on both counts. In the `messages` array that Inference hooks send to your AI security server (Claude Enterprise only), `role` is either `user` or `assistant`. Tool results sit under `user`, matching the content model of the public Messages API, so a `user` entry may hold a `tool_result` block and no typed text. Check each block's `type` to tell them apart.

Strict alternation isn't guaranteed either. The transcript leaves out some content, and a turn whose every block is excluded is omitted entirely. Two entries with the same role can therefore be adjacent. Read `role` on each entry and don't infer it from position.